Every customer of a Claude Platform vendor that will apply to Anthropic for zero data retention (ZDR) needs its own user profile, whose ID the vendor then uses to attribute each request for that customer. The profile's access type must be `application`, which is also the default. CLI users set it with `--access-type`, C# and Go code with `AccessType`, Java and PHP code with `accessType`; the field's base name is `access_type`.